Keyboard shortcuts and runs of keystrokes are written with different separators in the beta browser toolset of the Claude API. Modifiers are combined with a key using a plus sign, as in "cmd+shift+p" or "ctrl+a". Several presses in a row are separated by spaces, as in "Backspace Backspace Delete". The action that accepts this notation and presses the keys is `key`, with the input type `BetaBrowserKeyInput`.